**Starting a subagent without CLAUDE.md files (TypeScript Claude Agent SDK)**

To have a subagent begin without the CLAUDE.md files at user, project and local level, set the boolean `omitClaudeMd` in its `AgentDefinition`. Three limits apply. Managed policy files load regardless. An agent running as the main thread agent ignores the setting. Availability starts at TypeScript Agent SDK v0.3.271, with no counterpart in the Python SDK's `AgentDefinition`.

```typescript
agents: {
  "doc-reviewer": {
    description: "Reviews documentation.",
    prompt: "You review documentation files.",
    tools: ["Read", "Grep"],
    omitClaudeMd: true
  }
}
```